Leaving out `initial_events` changes what a create request does in Claude Managed Agents (beta). The session gets registered, yet the agent begins no work. To hand it a task, send a user event, such as a `user.message`, to the session afterward. Alternatively, include `initial_events` (Java, PHP: `initialEvents`; C#, Go: `InitialEvents`) with the first event, and the work starts from the create request itself.